For a one-off load test, the developer of a sports-league match recapper wants Claude API calls to go to a spare workspace. She exports a different workspace ID in her shell, reruns the program, and finds that nothing changed.

Her program authenticates through a configuration profile, a named JSON file that the Anthropic SDK and the `ant` CLI read, and it contains this field:

```json
{ "workspace_id": "wrkspc_..." }
```

When a profile is loaded, environment variables fill the fields it omits but never override fields it sets explicitly. `ANTHROPIC_WORKSPACE_ID` therefore supplies `workspace_id` only when the active profile does not set it.

She has two options for her Workload Identity Federation setup. Removing `workspace_id` from the profile lets the variable decide on each run. Writing a second profile with the spare workspace's ID and naming it in `ANTHROPIC_PROFILE` leaves the original untouched.